An oceanography group collects buoy readings from agency websites that only offer click-through download forms. The lead programmer wants a Claude Mythos model to work those forms and is asking partner labs which platform each one uses.

The browser and computer use SDK toolsets fit: these beta Python and TypeScript SDK classes connect Claude to a browser or desktop through the Messages API. Claude Mythos 5.1 and Claude Mythos 5 support them on the Claude API, Claude Models on Google Cloud (Anthropic managed and Google managed), Microsoft Foundry (hosted on Anthropic) and Amazon Bedrock. Claude Mythos 5.2 is listed on the same platforms except Amazon Bedrock.

A lab on Bedrock can therefore pick Claude Mythos 5.1 or 5. Labs on Claude Platform on AWS or Microsoft Foundry (hosted on Azure) need a model from another family, because those two list no Claude Mythos model for the toolsets.